**I thought Claude's science viewers were only for protein structures. My work is mostly alignments and variant files. Is there anything for me?**

There is. Claude Science has interactive viewers for sequence alignments and for genome tracks.

The alignment viewer opens `.aln`, `.sto` and `.afa` files, and lets you search the sequences and change how they are colored. The genome track viewer opens `.vcf`, `.bed`, `.gff3` and `.gtf` files, where you can jump to a position and zoom in on variants, genes or regions.

After adding Claude Science to Claude, ask for an alignment or genome file and select it in Claude's answer on a computer. If a file over 10 MB opens as text, ask Claude for a smaller one, such as one region of the genome.